**My best ideas show up on Saturday when I'm nowhere near my desk. I assumed Claude Cowork was useless to me until I got back to my computer. Is that right?**

Not necessarily. Claude Cowork can run in the cloud, and that lets you hand off a task from your phone. It suits the situation you describe, where something comes to mind off-hours and you want to pass it to Claude right then.

Two conditions apply. Running Cowork in the cloud is in beta, and it is available only on eligible plans, so your plan has to qualify before you can rely on it. The Claude Academy course "Introduction to Claude Cowork" lists it as one of the exercises to try within the week.